Each Monday, an office manager at an architecture firm wants to see who has asked for a higher Claude spending cap, starting with the newest asks, and then look closely at any that seem unusual.

Such asks are called spend limit increase requests in the Claude API's beta Spend Limits API, and two endpoints read them:

```
GET /v1/organizations/spend_limit_increase_requests
GET /v1/organizations/spend_limit_increase_requests/{spend_limit_increase_request_id}
```

The first, List Spend Limit Increase Requests, lists the requests most recent first, so the newest ones already sit at the top without extra sorting. The second, Get Spend Limit Increase Request, retrieves a single request, identified by the ID placed at `{spend_limit_increase_request_id}`. These endpoints have their own path, `spend_limit_increase_requests`, directly under `/v1/organizations/`, and are not nested beneath `/v1/organizations/spend_limits`.